**Q: Every multi-agent system needs some lead agent directing the others, doesn't it?**

A: The shared state pattern has no central coordinator. In Anthropic's description, from the April 10, 2026 post "Multi-agent coordination patterns," agents operate autonomously and coordinate through a persistent store that all of them can read and write directly. The store can be a shared database, file system or document. Agents check it for relevant information, act on what they find and write their findings back. Work typically begins when an initialization step seeds the store with a question or dataset. It ends when a termination condition is met: a time limit, a convergence threshold, or a designated agent determining that the store contains a sufficient answer.